SEP-2085, created on 2025-12-05 for the Model Context Protocol project, raises no backward compatibility concerns. It adds two new procedures to the project's governance, one for Lead Maintainer succession and one for amending the governance structure, and it does so without modifying the existing governance structures. The proposal is a Process SEP in Final status, retained as a historical record of the design as accepted, and changes made after finalization are not reflected in it.